**Q: Our CI can tell us whether Claude's patch passes. Can we use that to avoid paying for high effort on every job?**

Yes. When an outcome is checkable, the cheapest policy on the Claude Platform is not one fixed effort level (the setting that governs how much thinking, tool calling, and self-verification the model does). Run every task at a low setting, then re-run only the failures at a higher one.

Two conditions come with it. You need a trustworthy failure signal: if your tests pass bad work, those failures slip through and never get the second run. You also pay in latency, since each task that fails the first pass takes two runs' worth of wall-clock time.